The dashboard of an essay-feedback service marks a school's overnight bulk job as successful once the submission is accepted. In the morning there is no feedback, although a single live request with the same school label fails instantly.

The label is a user profile ID, a `uprof_` value sent in the `anthropic-user-profile-id` header to attribute traffic to one end customer. The Claude API checks it fully on a direct Messages request and returns a `400` `invalid_request_error` on failure.

Message Batches work differently. Unless the workspace has a user profile attached, creating a batch checks the ID's format and nothing else. A well-formed ID that fails the remaining check, such as one from another organization, still yields a batch. Every request in it ends as an `errored` result containing an `invalid_request_error`.

The dashboard should judge success from the per-request results, not from batch creation.